Marco's habit after any network change is to open a Claude Code session and ask it to try a few websites. It tells him little about DNS or cloud metadata, and he forgets a different test each time.

His self-hosted runners send session traffic through the self-hosted Agent Proxy (public beta), under an egress rule that limits what runners reach. The egress check script, a Bash script saved as `egress-check.sh`, covers this setup. It checks that the proxy answers and that other paths, such as DNS, outside hosts, and cloud metadata, are blocked.

Marco runs it from his own shell on a throwaway runner, as the runner's user and outside any session. In Kubernetes, with a throwaway pod named `egress-check` started from the runner's pod template, the command is:

```bash
kubectl -n claude-runners exec -i egress-check -- bash -s < egress-check.sh
```